**First time on Amazon Bedrock. I typed `claude-opus-4-6` into my Converse call because that's the name I know. Did I miss something?**

You need the Bedrock-style model ID. On Amazon Bedrock, Claude Opus 4.6 is identified as:

```
global.anthropic.claude-opus-4-6-v1
```

The rest of your setup is on the right track. Claude Opus 4.6 is served from Bedrock's `bedrock-runtime` endpoint, and Converse is one of the two APIs for it there; InvokeModel is the other. The shorter `claude-opus-4-6` that you remembered is the ID on the Claude API, Claude Platform on AWS, Microsoft Foundry, and both Google Cloud offerings (Google managed and Anthropic managed). When you swap the value, keep both the `global.anthropic.` prefix and the `-v1` suffix.